Before approving a fix for an agent whose history keeps outgrowing its window, Marcus, an engineering lead at a freight company, asks exactly what happens to the messages when the history gets shrunk.

With `compaction_control` in the Anthropic Python SDK (0.74.1 or later), as the Claude Cookbook recipe of November 24, 2025 describes it, compaction runs in five steps:

1. Token usage is monitored on each turn of the conversation.
2. When the threshold is exceeded, a summary prompt is injected as a user turn.
3. The model generates a summary wrapped in `<summary></summary>` tags.
4. The conversation history is cleared, and only the summary remains.
5. The task continues with that compressed context.

The point for Marcus is step four: the agent resumes with only the summary. The same recipe recommends server-side compaction for Opus 4.6.